The link limit for `REVIEW.md` in Claude Code's Code Review is 64 Markdown links. A `REVIEW.md`, the file with a repository's review instructions, is skipped when it carries more than that. Cutting the links to 64 or fewer is the fix. The **Claude Code Review** check run flags the skip with "they link to a file this pull request modifies, or carry more links than the review checks", a message that has other possible causes too. For the root `REVIEW.md`, check the files it includes as well.